**Q: I'm building an MCP host. A user pastes in a skill URI that I've never seen in any listing. Can I refuse it?**

Not merely for being unlisted. In SEP-2640, the MCP Skills Extension proposal created on 2026-04-23, hosts MUST support loading a skill given only its URI. A skill here is an Agent Skills directory with a `SKILL.md`, served as MCP resources under an address such as `skill://acme/billing/refunds/SKILL.md`.

This is the baseline on which the other mechanisms are built: a model that has the URI can read the skill. The URI may come from the server's instructions, from another skill, or from the user, as in your case. SEP-2640 is a Final, historical record, so check the current MCP specification for changes made after it was finalized.